A reader of an earnings preview who wants to trace a figure or claim back to its origin needs the references sorted by kind. Reported numbers go under Quarterly Financials, multiples and market cap under Valuation, and management statements under Transcript Claims. Consensus figures belong to Estimates & Consensus, items such as analyst upgrades to News & Analyst Commentary, and returns to Stock Performance. These six groups make up the "Data Sources & Calculations" appendix in the report template of the S&P Global plugin's earnings-preview-beta skill, found in the anthropics/financial-services GitHub repository.